Effort is the parameter that steers thinking on Claude Mythos 5.1. The model runs adaptive thinking at all times, meaning it judges for itself how much to think, and effort guides that judgment. On the Claude API the parameter's default for Claude Mythos 5.1 is `high`. Access to the model requires verification through one of Anthropic's programs.